# Troubleshooting: timeouts through LiteLLM while Claude thinks

**Symptom.** Streaming requests to Claude that pass through the LiteLLM gateway time out during long thinking. The failure appears even in apps that never display thinking summaries.

**Background.** Claude can reason for some time before any text is ready. The Claude API keeps the stream open in that period by sending events with no text in them, such as `thinking_delta` events that hold an empty string.

**Cause.** LiteLLM's OpenAI-format routes, `/chat/completions` among them, discard those empty events. The client no longer receives them, so a long stretch of thinking can outlast its timeout.

**Fix.** Any one of these three changes avoids the problem:

1. Give the client a longer timeout.
2. Send requests to LiteLLM's `/v1/messages` route.
3. When running a LiteLLM proxy, open its configuration file and set `sse_keepalive_ping_interval_seconds` to `15` under `litellm_settings`.

**If LiteLLM is not involved.** Look at how the client or proxy measures inactivity. A timer that restarts only when text arrives can expire on a healthy stream. Make every event restart it, or raise the limit.

**A related false alarm.** Apps that send the `thinking-token-count-2026-05-13` beta header receive `estimated_tokens` values, which approximate the reasoning tokens produced since the previous estimate. These values come at uneven intervals. A watchdog that treats a gap between estimates as a hang will flag responses that are still in progress.